The Testing Checklist in skills/CLAUDE.md applies before notebook changes are committed to the Skills Cookbook in anthropics/claude-cookbooks. It has six items: restart the kernel and run all cells, verify that all file downloads work, check `outputs/` for generated files, validate that the files open correctly in native apps, update the `skills_cookbook_plan.md` checklist, and test in a fresh virtual environment.